A structural biologist works from a thin laptop with no graphics card. Her company's GPUs live in a Kubernetes cluster, and she assumes she needs a GPU workstation of her own to drive a binder design run.

She does not. In Route B of Binder Gauntlet, the miniprotein binder design plugin in Anthropic's anthropics/life-sciences repository, each GPU step runs as a batch job on the cluster while Claude Code holds the design loop. On Kubernetes, Claude Code can run on any machine that has two things: the `kubectl` command-line tool and a kubeconfig context for the cluster. That machine needs no GPU itself, since the GPU work happens in the cluster's jobs. Her laptop qualifies if it has both. The README cautions that Route B has not yet been run on a customer's cluster.